After moving a long-running code review agent to Claude Opus 4.6, a team lead tells her developers that they can stop thinking about context size, since the whole job now fits. Claude Opus 4.6 and Claude Sonnet 4.6 do provide a 1M-token context window, but fitting inside it does not prevent context rot. Context rot is the decline in a model's ability to recall information accurately as the number of tokens in the window grows. In long agent runs, recall of deeply buried details degrades as the window fills, even though the content is technically still present and no limit has been reached. The team therefore still has reason to use the Claude API's first-party context tools: compaction summarizes a long conversation, tool-result clearing drops old re-fetchable results, and memory keeps notes in persistent external storage outside active context.